A clinic student sometimes needs only to tell a client that a document was filed or that the clinic is waiting to hear back. For short, routine notes like these, the legal-clinic plugin in Anthropic's claude-for-legal repository provides the "Brief status update" template inside its client-letter skill. When the client needs a fuller account of the case, the template is the wrong tool, and the update belongs to `/status client` instead.